Linked billing sets two conditions on the customer's side. First, the customer needs a Claude organization that pays Anthropic directly. Second, whoever approves the developer's OAuth app must hold the Admin role or the Billing role in that customer organization; a person with neither role can't approve. Linked billing is the Claude Platform OAuth feature, currently in beta, through which customers pay for a product's Claude usage with their own organization.